`src/server-http.ts`, the HTTP entry point of the Managed Agents MCP server (TypeScript) in anthropics/claude-quickstarts, checks two request headers. It answers 421 unless `Host` is one it was told about: the loopback names by default, or `ALLOWED_HOSTS`. It answers 403 to any request carrying an `Origin` that is not in `ALLOWED_ORIGINS`. Server-to-server MCP clients send no `Origin`, so that second check only stops browsers. Together they close DNS rebinding, where a web page you visit resolves its own hostname to `127.0.0.1` and talks to the server's local port on your laptop.